`SKILL.md` is the file that defines a Claude Code skill, and it has to sit inside a folder for that skill:

```text
.claude/skills/name/SKILL.md
```

A single Markdown file placed directly in the skills directory, at `.claude/skills/name.md`, is in the wrong location. A skill saved that way doesn't appear in `/skills`, the command that lists available skills from project, user, and plugin sources.